Setting up a new workstation, Kwame copies over his Claude Code user settings but not his `~/.claude/plugins/` folder. His settings name a plugin catalog this machine has never downloaded, and he wonders whether he must clone it himself.

Claude Code handles this case. After a session starts, it checks the declared marketplaces in the background, meaning those listed under `extraKnownMarketplaces` in settings. If one is missing from `known_marketplaces.json`, the record of fetched marketplaces, Claude Code clones it and can download enabled plugins that aren't cached yet. In an interactive session, it then reloads plugins.

Kwame can start an interactive session and let the background check run. Because startup loads only from `installed_plugins.json` and the cache, uncached plugins aren't present at the first moment. If the `/plugin` **Errors** tab shows `Plugin "<name>" not cached at <path>`, that message has its own troubleshooting fix.